Start Claude Code inside a VS Code or JetBrains terminal and run `/config`, and one of the options listed is **Auto-install IDE extension**. Running in one of those editor terminals is the condition for the option to appear. It corresponds to the Boolean global config key `autoInstallIdeExtension`, which you can also edit by hand in `~/.claude.json` and which Claude Code ignores in `settings.json`.